# Weekly Planning in the Claude App with the Microsoft 365 Connector

Planning a week by hand usually involves opening a calendar, scanning an inbox, checking a few documents, and working out mentally which meetings need preparation and what is urgent. The Claude app can do that synthesis. It reads a connected calendar and inbox simultaneously, notices connections that people miss while switching between tools, and produces a structured overview of what needs attention and when there is time to deal with it.

Access comes from a connector, which is a link between Claude and an outside workspace. The Microsoft 365 connector, found in Settings > Connectors, opens up five kinds of material: Outlook calendar, email, SharePoint documents, OneDrive files, and Teams conversations.

On the calendar side, Claude can use that connection to pick out meetings that require prep or where the user is making decisions. It can show where the user is overbooked, where real focus time exists, and which scheduling problems need fixing now. Because it searches the connected tools together, it can also relate the schedule to the communications around it. An unread 12-page pre-read, for instance, matters because a product strategy meeting on Tuesday depends on it.

On the email side, Claude can triage an Outlook inbox, meaning it sorts messages into tiers such as urgent, high priority and can-wait. The triage can call out weekend emails that need handling, threads from the previous week that turn urgent if ignored, and colleagues who are blocked until they get a response.